For the widest choice of models that show status notes between tool calls, five platforms qualify: the Claude API, Claude Models on Google Cloud (Anthropic managed), Claude Models on Google Cloud (Google managed), Microsoft Foundry (hosted on Anthropic) and Amazon Bedrock (bedrock-runtime). Each carries the whole set for the Messages API beta called progress updates, namely Claude Opus 5.6 and 5.5, Claude Sonnet 5.6 and 5.5, Claude Mythos 5.2 and 5.1, and Claude Fable 5.2, 5.1 and 5. Other platforms with the beta list fewer models.